**Q: First-time founder here. How do I know when my description of the problem is good enough to start checking with real people?**

Anthropic's Founder's Playbook gives a four-part test for the Idea stage. Your problem statement should say precisely who has the problem, how often they have it, how severely it affects them, and what they currently do about it. In the guide's words, "A problem statement that can't answer those questions precisely isn't ready to validate." It advises working with Claude to sharpen the statement until it becomes a testable hypothesis, and says Claude is particularly useful for forcing that specificity. The starting hypothesis itself comes from your own domain expertise and up-front research.